**Q: I keep my schedule in Fantastical on my Mac. Is there a way to let Claude see what's on it and maybe add things for me?**

Yes. The Claude marketplace lists a plugin called Fantastical, at claude.com/marketplace/plugins/fantastical, which works with Fantastical for Mac. Its listing says it can "Read events and tasks, create new items, make basic edits, and delete items from Fantastical for Mac." That covers both parts of your question: Claude can read the events and tasks you have there, and it can create new items. It can also change existing items and remove them, though the listing describes the editing as basic. The listing page has an "Add to Claude" link, which opens in a new tab.